# Reading refusals in a gateway log

An MCP gateway in front of a self-hosted Claude Managed Agents server validates agent identity tokens, the JWTs that name the calling agent. Some refusals are gateway bugs and others are correct. Assume below that the signature and token header already passed.

**Symptom: the first request of a call succeeds and a later one is rejected as a replay.**
This is a bug. Each tool listing and each tool call gets a newly signed token, but a single one can need several requests with that same token. Allow a repeated `jti`.

**Symptom: the parent agent works, and its subagent is refused.**
The gateway has no rule for the subagent. Access rules rest on `agent_id`, the agent's ID in the API, and subagents need rules for their own IDs. Don't fix this by accepting every token with the right audience, since any agent's author can ask for a token for that audience.

**Symptom: tool calls from sessions created with the server API key fail a caller-based rule.**
The refusal is correct. Under single sign-on, `actor_sub` and `actor_iss` can name the caller who created the session, but all tokens of such sessions can lack `actor_sub`, and so can tool-listing and subagent-call tokens. A caller-dependent rule should refuse tool calls without it. Even when present, the claim isn't the caller's approval, because the model picks the call.

**Symptom: every token is refused.**
Compare the gateway's expectations with the remaining claims. `iss` must equal your issuer URL, `aud` must equal the gateway's audience, and `token_use` must be `agent`. `exp` has to be in the future, while `iat` must not be.